A plant that is not ready to review how its other systems could be connected can postpone that part of onboarding in the Claude for Manufacturing plugin by saying "Later". Nothing is dropped, because every affected system remains on the gaps list marked "connector options not reviewed". To return to the review as a standalone run, the plant asks "what are our connector options". The step that these two phrases stop and restart is Connector options, Step 12 of the plugin's `onboarding` skill.